**How to take a personal Claude Code Skill to your team, the Claude API, and claude.ai**

Suppose you wrote a custom Agent Skill called `changelog-writer`, a directory of instructions that Claude Code picks up from `~/.claude/skills/`. That location makes it personal. These steps widen its reach.

**Step 1: Confirm the file is complete.** Wherever it ends up, the Skill needs a `SKILL.md` file whose first lines are YAML frontmatter holding `name` and `description`, with the Markdown guidance underneath:

```markdown
---
name: changelog-writer
description: Turn merged changes into changelog entries. Use when the user asks for release notes or a changelog.
---

# Changelog Writer

## Instructions
Group changes into added, fixed, and removed.

## Examples
"Draft the changelog for this release."
```

**Step 2: Share it inside Claude Code.** Copy the directory into a project's `.claude/skills/` folder to make it project-based. A Claude Code plugin is another way to distribute it. Neither route involves an API upload.

**Step 3: Upload it to the Claude API.** Nothing carries over from Claude Code, whose Skills live on the filesystem apart from both the API and claude.ai. Create the Skill through the Skills API (the `/v1/skills` endpoints). After that, every member of the workspace can access it, because sharing on the Claude API is workspace-wide. Check that the Skill works without network access or runtime package installation, since the API's container offers neither.

**Step 4: Upload it again for claude.ai.** An API upload does not appear on claude.ai, and a claude.ai upload does not reach the API. On claude.ai, custom Skills go in as zip files, on Pro, Max, Ultra, Team, and Enterprise plans with code execution enabled.

**Step 5: Maintain each copy.** Custom Skills never sync across surfaces, so you manage all of these separately.